A plugin can be absent from the opening turn of a non-interactive Claude Code run, whether started with `-p` or in CI. The cause is that such runs install marketplaces and plugins in the background. A job that depends on the plugin from the start can hold the first query until the install is done by setting one environment variable to `1`:

```bash
export CLAUDE_CODE_SYNC_PLUGIN_INSTALL=1
```